Anthropic's grants on a customer-owned Google Cloud bucket in Enterprise Frontier Safeguards (EFS, in beta) are still needed after Anthropic stops writing to it. Anthropic uses that access to read what's stored and to delete what has expired. Talk to your Anthropic account team and wait for their answer, and remove the grants only once the team confirms that Anthropic has stopped using the bucket.